Priya runs infrastructure for a logistics company, and her team already describes its systems as Terraform configuration. She has a handful of short runbook notes that she wants kept as code too, reviewed and applied like everything else.

The Anthropic Terraform provider, published in the GitHub repository anthropics/terraform-provider-anthropic, has a resource for this: `anthropic_beta_memory`. It manages one memory, which is a text document stored at a path inside a memory store. Each note becomes one resource block:

```terraform
resource "anthropic_beta_memory" "example_beta_memory" {
  memory_store_id = anthropic_beta_memory_store.example_beta_memory_store.id
  content         = "Re-run a failed job once before you investigate; a second failure is not a flake."
  path            = "/runbooks/flaky-jobs.md"
}
```

The provider is in public beta. Anthropic warns that continued development may bring breaking changes that require updates to her configuration.